Planning a school fundraiser left Amina, a parent volunteer, with a long conversation in Claude about vendors, costs and tasks. The other volunteers will not read a chat transcript, so she wants something tidy that they can look over and respond to.

The Jetpost plugin for Claude can turn a conversation into a formatted doc. Its listing in the Claude marketplace names three kinds of formatting: tables, checklists and collapsible sections. These match Amina's material, since vendor costs suit a table, tasks suit a checklist, and background detail can sit in sections that fold away. Once the doc exists, Jetpost gives her two ways to bring others in. She can share it with a link, or she can invite people to comment on it, which suits the volunteers whose feedback she needs.